**A 6.8-fold cost difference on Claude Opus 5.5**

Billing every input token at the input price would have put a Claude Opus 5.5 triage session at $6.93 USD, with output tokens unchanged. The three sessions Anthropic recorded on its 20-issue job averaged $1.02 USD instead, which is 85% less, or a factor of 6.8. They ran without pauses at `medium`, the default effort for Claude Opus 5.5. That gap, computed from recorded token counts, is the effect of prompt caching at the 5-minute duration on the Claude API.